`client.beta.agents.create` in the Python SDK (1.13.0 or later) creates a Claude Managed Agents (beta) agent with dynamic workflows, which run many agents in phases, when given a `multiagent_20261001` block. The TypeScript call takes the same fields.

```python
agent = client.beta.agents.create(
    name="Contract Reviewer",
    model="claude-opus-5-6",
    system="You review contracts. When you're asked to review more than a few contracts, start a workflow run that reads them in parallel and combines the findings. Review one or two contracts yourself, without a run.",
    tools=[{"type": "agent_toolset_20260401",
            "default_config": {"permission_policy": {"type": "auto"}},
            "configs": [{"name": n, "enabled": False} for n in ("web_fetch", "web_search")]}],
    multiagent={"type": "multiagent_20261001", "workflows": {"type": "enabled"}},
)
```

The `system` text says when to start a run, and `configs` disables `web_fetch` and `web_search`.